Spend caps in a Claude Enterprise rollout work best for adoption when they are sized to typical usage. Caps at that level keep members working instead of paused, so adoption isn't throttled. They are paired with a monthly review of caps and requests. When spend climbs, that review should move the settings, not just the caps, so raising a limit is not the only response it considers.